**Q: Explain by Scrimba ships two pieces, one that connects to Scrimba's site and one that makes the explainer. Correct?**

Yes. The Claude marketplace listing for the Explain by Scrimba plugin shows two components under "What's included". The first is named Scrimba Explain, and it connects to scrimba.com. The second is named `explain`, in lowercase, and it creates a Scrimba video explainer, which the listing describes as an instantly generated, narrated video rendered live on scrimba.com. The names are easy to mix up: Explain by Scrimba is the plugin as a whole, while Scrimba Explain and `explain` are its two parts.